Dremio's Model Context Protocol (MCP) server gives AI agents a way to query enterprise lakehouse data, and the Dremio Cloud listing in the Claude marketplace says where those queries run. According to the listing, they are executed directly on the data in the lakehouse, with Iceberg, Parquet and Delta named in parentheses. Dremio adds that this involves no data duplication or movement.